**`client.beta.messages.tool_runner` and the memory tool**

`client.beta.messages.tool_runner` is the Python SDK's tool runner, which drives the tool-use loop for you, and it lives in the SDK's beta namespace along with the memory helpers. That placement describes the SDK surface only. The Claude API memory tool is a stable feature that requires no beta header, so the entry `{"type": "memory_20250818", "name": "memory"}` also works in a plain `client.messages.create` call with a model such as `claude-opus-5-6`.